While reviewing an invoice payment agent, a developer asks whether an "allow" in the event log proves that her finance screen produced it. It doesn't. In a Claude Managed Agents session with async tools, the agent writes scripts that call its tools, and a script holding a Developer API key or a Claude API access token can confirm its own call. The agent should not be given such a credential.

The client also keeps its own record: `approved.add(call.id)` when its approval step allows a call. Before running a custom tool call whose `evaluated_permission` is `"ask"`, it checks that set and answers with an error result if the ID is missing, even when an `allow` confirmation appeared. In Python:

```python
try:
    if call.evaluated_permission == "ask" and call.id not in approved:
        raise PermissionError("this client didn't approve the call")
    text, is_error = run_custom_tool(call) or "(no output)", False
except Exception as error:
    text, is_error = f"{call.name} failed: {error}", True
```

The text goes back in a `user.custom_tool_result` event with that `is_error` value.